**Q: Our UI renders Claude's output live from a stream. What will my event loop see when client-side fallback kicks in, and is an answer guaranteed?**

Your loop keeps reading the same stream. Client-side fallback, the beta Claude SDK middleware that retries a refused request on the next model in your list, adds the fallback model's events to the stream that's already open. Streaming code therefore works as usual, and the final message tells you which model answered. An answer isn't guaranteed. Some refusals aren't retried in a stream, so your app still has to check the stop reason once the stream finishes; the client-side fallback reference documentation lists those cases. A refusal also reaches you when every model on the list declines, because the SDK then returns the last refusal and raises no error.